**I was going to fire off all my Claude project tag updates in parallel. Anything to watch for?**

Watch your organization's Admin API rate limit, because the project tag endpoints (in beta) count toward it. Each request names a single project or adds a single value, so the number of requests grows with the size of the job. Tagging 500 projects takes at least 500 calls to Update Project Tags, and adding 40 values to a tag key's list takes 40 calls to Add Project Tag Value. Work out that total first, then pace the bulk job so that it allows for the rate limit.